An interrupt can lead the server to close a call in a Claude Managed Agents session with async tools (beta, header `managed-agents-2026-04-01`). Your code is responsible for halting any work for that call that shouldn't go on. Denial of a call and failure of a built-in or MCP call look similar on the session's stream. Each of these cases leaves the call with an error result that you didn't send.